While cleaning up after a prolific teammate's departure, a platform engineer collects the IDs of everything that person left shared in Claude, and her list comes out shorter than the reported total. This is expected behavior of the `org_user_shares_retained` activity in the Claude Compliance API feed, `GET /v1/compliance/activities`. The activity lists tagged IDs of still-shared resources in four optional arrays: `claude_project_ids`, `claude_chat_ids`, `plugin_ids` and `skill_ids`. Together, not each, these arrays hold at most the first 50 resources, so `resource_count`, the number of distinct still-shared resources, can be larger than the IDs shown. Her script should check `truncated`. It is true when the ID lists leave out some still-shared resources or when the counts stopped at their limit.